**Questions about the thumbs up/down button in Claude Free, Pro and Max**

The thumbs up/down button lets a user of Anthropic's consumer Claude products (the Free, Pro and Max plans) send feedback to Anthropic. These answers describe what happens to that feedback.

*I rated one reply. Is only that reply stored?*
No. Anthropic stores the entire related conversation, together with any content, custom styles or conversation preferences.

*Where is it kept, and for how long?*
The conversation is held in Anthropic's secured back-end for up to 5 years.

*I had Google Drive connected. Did my files go with the feedback?*
Raw content from connectors such as Google Drive is not part of feedback data, and neither is raw content from remote or local MCP servers. The exception is material that was directly copied into the conversation with Claude, which may be included.

*Is the feedback tied to my email address when Anthropic uses it?*
Before Anthropic uses feedback, it de-links it from the user ID, of which an email address is an example.

*Will it be joined to my other chats?*
Anthropic does not combine the feedback with the user's other conversations with Claude.

*What does Anthropic do with it?*
As permitted under applicable laws, Anthropic may use feedback for four purposes: analyzing the effectiveness of its Services, conducting research, studying user behavior and training its AI models.

*Do these answers hold for Claude for Work or the Anthropic API?*
Those are commercial products, and a separate Privacy Center article covers them.